# Annotated listing: `main.go` with the Anthropic Go SDK

This program sends one question to Claude through the Claude API's Messages API and prints the answer. It lives in a Go module prepared with three commands:

```bash
mkdir claude-quickstart && cd claude-quickstart
go mod init claude-quickstart
go get github.com/anthropics/anthropic-sdk-go/v2
```

```go
package main

import (
	"context"
	"fmt"
	"log"

	"github.com/anthropics/anthropic-sdk-go/v2" // (1)
)

func main() {
	client := anthropic.NewClient()

	message, err := client.Messages.New(context.Background(), anthropic.MessageNewParams{ // (2)
		Model:     anthropic.ModelClaudeOpus5_6,
		MaxTokens: 1000,
		Messages: []anthropic.MessageParam{
			anthropic.NewUserMessage(anthropic.NewTextBlock("How do tides form?")), // (3)
		},
	})
	if err != nil { // (4)
		log.Fatal(err)
	}

	for _, block := range message.Content { // (5)
		if textBlock, ok := block.AsAny().(anthropic.TextBlock); ok {
			fmt.Println(textBlock.Text)
		}
	}
}
```

1. The import repeats the exact path given to `go get`, including the `/v2` ending.
2. `client.Messages.New` accepts two arguments. A context comes first, here `context.Background()`. An `anthropic.MessageNewParams` struct follows, with `Model`, `MaxTokens` and `Messages` filled in.
3. Two helpers assemble the user turn from the inside out. `anthropic.NewTextBlock` turns the string into a text block, and `anthropic.NewUserMessage` wraps that block so that it can sit in the `[]anthropic.MessageParam` slice.
4. The call hands back a message and an error. A non-nil error goes to `log.Fatal(err)` before anything in the message is read.
5. `message.Content` holds a collection of content blocks, the pieces that make up a reply, and not one string. The type assertion on `block.AsAny()` sets `ok` when a block is an `anthropic.TextBlock`, so only Claude's text reaches the terminal.

Start the program with `go run .`. The SDK picks up credentials from an earlier `ant auth login` sign-in, or from the `ANTHROPIC_API_KEY` environment variable when that is set.